Typing `bash` works fine inside the custom image used by an aquarium-supply shop, because the shell was installed under `/usr/local/bin` and that folder is on the search path. The shop is about to run its Claude agent's tools in this image, and the developer assumes the shell requirement is met.

It is not. The SDK helpers for a self-hosted Claude Managed Agents worker (`EnvironmentWorker`, which executes tools on your infrastructure) require bash at exactly `/bin/bash`. They do not consult `PATH` for it, so the image must provide that path.

The remaining checklist depends on the SDK language:

- TypeScript needs Node.js 22+, with `unzip` and `tar` available on `PATH`.
- Python and Go extract archives with their standard libraries, so those two utilities are not required for extraction.

If sessions attach memory stores, the host must also be Linux or macOS with a writable `/mnt/memory`.